**How to spend less on Claude usage credits**

Usage credits let Pro, Max, and Ultra subscribers keep using Claude at standard API rates after their plan's included usage is exhausted. These steps keep that extra bill small.

1. **Pick an efficient model.** For most tasks, use the most efficient Haiku model or the most recent Sonnet model. Both deliver excellent performance at lower token costs than Opus models.
2. **Spend included usage first.** On a plan with a session limit, schedule intensive work around the five-hour usage windows.
3. **Open a new conversation for each new topic.** A fresh chat keeps the context window (the material Claude processes in a conversation) small.
4. **Keep recurring documents in project knowledge.** Storing a frequently referenced file in a project replaces uploading it again and again. Project content still has a cost, however: documents in project files count toward context when a conversation uses them, and usage credits apply to every token processed, project content included.
5. **Begin with a conservative spending cap.** Adjust it later as your real needs become clear.
6. **Check the results in Settings > Usage.** The usage dashboard there reports consumption in real time, the month-to-date cost of usage credits, and a usage history for spotting past patterns. Included plan usage and usage credit consumption are clearly separated, so you can see how much of your work went beyond the plan.